Checking launches, feature risks and marketing claims against one company's own risk calibration and house framework requires a record of how that company works. In Anthropic's claude-for-legal repository, that record is a plain-text file written by a setup interview and consulted on every run, and none of the user's answers are locked in. Alongside this practice profile, which holds the review framework, risk calibration and escalation matrix, sit a launch review archive and a marketing claims log. All three are kept by the `product-legal` plugin, whose setup step is the cold-start interview.